**Why earlier thinking leaves the context after an ordinary user message**

All the thinking blocks from earlier in a conversation can disappear from the context at one moment: when the user sends something other than a tool result, such as a follow-up question. Thinking blocks carry Claude's reasoning in an assistant response. Their removal is the default on Claude models that strip earlier thinking, meaning models that retain only the turn in progress. In the Claude API that describes Claude Haiku 4.5, and also Claude Sonnet 4.5, Claude Opus 4.1, Claude Opus 4 and Claude Sonnet 4 wherever a platform still offers them.